Amara's bedtime-story generator works, yet she can't tell whether it is using the API credits from her Claude Ultra plan. She belongs to two Claude Console organizations, linked one of them to the plan, and wants to see how much credit she has and when it lapses.

The place to look is the **Promotional credits** section of the Billing page in the Claude Console, at platform.claude.com/spending/billing. API credits included with Claude Max, Ultra, and Team plans appear there with their amount and expiry date. The expiry date is worth noting, since unused credits don't roll over.

The credits arrive in the linked organization, and requests meant to use them are made in that organization. Amara confirms that her story generator sends its Claude API requests in the one she linked and not in the other.